**Briefing: the Base44 connector in the claude.com marketplace**

*What it is.* Base44 has a connector listed in the claude.com marketplace under the tagline "Build and manage Base44 apps". The connector lets a person create, edit and manage Base44 apps directly from Claude. An "Add to Claude" link on the listing opens in a new tab.

*How Base44 is presented.* The listing calls Base44 "an AI-powered app builder that turns ideas into production-ready apps, faster." That wording is the listing's own characterization of the product, and it appears alongside an invitation to make Base44 "a native part of your AI workflow".

*How an app gets started.* The starting point is a description. According to the listing, the user describes what they want to build, and Base44 generates a full-stack project from that description. "Full-stack" refers to a project that covers both the part that users see and the parts that run behind it. The listing names three components of the generated project:

1. Data models
2. Backend logic
3. A working UI (user interface)

*Who does what.* In the arrangement that the listing describes, Claude is the place where the user works, and Base44 is the party that generates the project. The user supplies the idea in words, and Base44 produces the data models, the backend logic and the interface. Creation is one of three activities that the listing attributes to the connector, since editing and managing Base44 apps from Claude are also part of its stated purpose.